A subagent's own `execution_identity` does not set its role inside a coordinator's session. In Claude Managed Agents on Amazon Bedrock (beta), that field names the IAM role an agent's sessions run as, unless a session names another role. When the agent takes part as a subagent in a session belonging to a coordinator, it runs as that session's role, whatever role its own agent definition names.